**Letting Claude write to one more directory in Claude Code**

With `permissions.blockWritesOutsideWorkingDirectories` on, Claude can write to an outside path once an existing directory containing it has been added. Settings files like `~/.claude/settings.json` stay off limits even then, since Claude Code refuses them as settings files, so those edits are yours to make. For a directory that should be writable in all sessions, use `permissions.additionalDirectories` in your user or managed settings. Otherwise pass `--add-dir <directory>` when starting Claude Code, or run this at the prompt:

```text
/add-dir <directory>
```